`event_data.oidc_token` gives details of the OIDC token that a caller presented in a `platform_federated_authentication` activity, part of the Claude Compliance API feed at `GET /v1/compliance/activities`. The object is optional and may be null. It has two fields: `claims`, a map containing the verified claims from the token, and `jti`, a string with the token's unique identifier, taken from its `jti` claim. Either field can be missing or null as well.